**Stress-testing the prompt of a breakout agent**

To learn whether a prompt survives different mock data, copy the `data/` folder of a different breakout into yours and see how the agent does. Anthropic's Agent SDK workshop calls this swapping scenarios. To find weak spots more directly, push the agent toward a wrong answer and ask what prompt change would have stopped it, which the workshop calls going adversarial. Both are offered to people with time left after their breakout in `02-breakouts`.